The directory you launch from affects whether Claude Code re-enters a session's worktree, its separate git checkout. The main checkout works as a starting point, and so does another directory in the same repository. Starting inside the worktree is also fine if Claude Code made it with git in `.claude/worktrees/`; inside any other worktree, Claude Code has to be able to vouch for it. From one of these places, run Claude Code with the `--resume` flag:

```bash
claude --resume
```